**A federation rule over one week: an annotated change log**

This log follows an `anthropic_federation_rule` managed with the Anthropic Terraform provider. The rule's `workspace_ids` attribute lists workspaces.

**Monday.** The rule has `applies_to_all_workspaces = true`. An engineer destroys the `anthropic_federation_rule_workspace` for the sandbox workspace. The sandbox leaves `workspace_ids`, yet the rule remains enabled there, because the `true` setting enables it in every workspace no matter what the list holds. Enabling or disabling it in a workspace outside Terraform would likewise only edit the list.

**Tuesday.** One apply sets `applies_to_all_workspaces` to `false` and sets the rule's own `workspace_id` to production. The list now governs where the rule is enabled. It may contain more workspaces than production, so the team reads it. They add staging with an `anthropic_federation_rule_workspace`, which enables the rule in one more workspace.

**Wednesday.** An administrator disables the rule in staging outside Terraform. Since a resource names staging, `terraform plan` shows the change and `terraform apply` enables the rule there again.

**Thursday.** Someone enables the rule in the analytics workspace outside Terraform. A plain `terraform plan` reports no changes, and Terraform leaves the rule enabled in analytics.

**Friday morning.** Before applying anything, an engineer runs:

```bash
terraform plan -refresh-only
```

Analytics appears as an addition to `workspace_ids`.

**Friday afternoon.** An unrelated `terraform apply` writes the new list to state. From here on, no plan displays the addition. The Compliance API still holds a record of Wednesday's and Thursday's changes, including who made each one.